**Filtering and search in the Canopy build plan**

The Canopy build plan, found in Anthropic's archived riv2025-long-horizon-coding-agent-demo repository, specifies several ways to find issues in Canopy, a JIRA-like project management app. It calls for a JQL-like query language, filters that can be saved for reuse and shared by exporting them, and a history of recent searches. Full-text search uses MiniSearch, which the plan runs on the client side, and covers issue summaries, descriptions and comments.